**Q: The newest buckets in my Claude Enterprise cost report look too low. How do I know where the complete data ends?**

Check `data_refreshed_at` in the `GET /v1/organizations/analytics/cost_report` response. It is the RFC 3339 timestamp of the newest data refresh the request reads, and buckets beyond it are incomplete. For stable results, set `ending_at` to this value or earlier.

The value is determined when the first page is served, and later pages repeat it unless the first page returned null. Null means no export yet covers any part of the requested range, in which case every bucket's `results` list is empty.

The endpoint is legacy, for Claude Enterprise organizations using a key with the `read:analytics` scope; new integrations should use `GET /v1/organizations/analytics/cost`.